**Setting, replacing or clearing the default Claude Code managed settings**

Three tasks share one endpoint: storing default Claude Code managed settings, swapping the stored defaults for new ones, and removing them altogether. A Claude Enterprise organization enabled for the Claude Code Managed Settings API beta does all three by sending a POST request to `/v1/organizations/claude_code/managed_settings/rbac_group_default` on the Claude API. A JSON object in the body's `settings` field sets or replaces the defaults, and `null` clears them. This operation is named Update RBAC Group Default Claude Code Managed Settings.